**Q: Will the content-strategy skill in Anthropic's Small Business plugin give me a posting calendar and graphics too?**

It will not. The brief from the content-strategy skill is strategic output only, and it covers three decisions: what to push, what to offer and what to hold. Calendars and assets are left out of it on purpose, because they live in a different skill in the same plugin, `social-content-engine`. Adding Shopify and Stripe as data sources did not widen that scope. Shopify product images and descriptions are pulled and flow into asset generation downstream, but the brief itself stays a strategy document.